The identity provider (IdP) is where offboarding happens for connector access in Claude Enterprise. This holds under Enterprise-managed authorization (EMA), where the organization provisions connectors centrally through the IdP, and it holds equally in the default arrangement, where each member connects their own account. Adopting EMA changes how members get a connector, but offboarding runs through the IdP either way.